The rollback rules for grants apply to any self-hosted Claude Managed Agents deployment that uses workload authorization grants. Read them before you begin returning to the release that you ran before an upgrade. They matter because of two hazards: the rollback can lose the credentials that belong to the grants, and it can reinstate access that you had already taken away.